**Two edge cases in my browser executor: a URL whose scheme isn't http or https, and a call to `javascript_exec`, which I never built. Can I just drop those calls?**

Answer both, as errors. Claude's browser use tool (`browser_toolset_20260801` on the Claude API) expects a `tool_result` for every call to a member, meaning an individual tool in the set. A refused URL scheme and a disabled or unimplemented member each get `is_error: true` with text stating the reason:

```json
{
  "type": "tool_result",
  "tool_use_id": "toolu_013h2Q55HcNwVyapSpy2s5ZG",
  "toolset_name": "browser",
  "is_error": true,
  "content": "Error: javascript_exec is not enabled in this environment."
}
```

For the blocked navigation, keep the same shape and use content such as `Error: Navigation refused. Only http and https URLs are allowed.` Neither result carries a `browser_state` block.